Sticky notes cover a whiteboard at a car wash franchise: tone of voice, which Claude model, the link to the booking system, abilities, reusable know-how. The developer planning the membership assistant wants to know where each note will end up.

The Claude Console's builder for Claude Managed Agents sorts an agent definition into four groups of fields:

- **Model and system prompt:** the model is picked here, and the prompt is written in a full-width editor. The tone-of-voice note goes into that prompt.
- **MCP servers:** remote servers added by URL, with authentication so the agent can act on the developer's behalf.
- **Tools:** a pre-built agent toolset and MCP tools.
- **Skills:** Anthropic or custom skills from the organization's library.

The builder is in beta on every model, and Managed Agents is in beta on the Claude API and Claude Platform on AWS.